# Inference and description in a drafted statistical plan

The statistical plan that Anthropic's clinical-trial-protocol skill (anthropics/life-sciences) has Claude write separates results that are formally tested from results that are only described.

Formal inference follows Section 9.4.1, the first of subsections 9.4.1–9.4.9, all of which Claude is told to generate with detailed methods. Tests use an alpha of 0.05, two-sided unless the protocol specifies otherwise, and effects are reported with 95% confidence intervals. Age, sex, baseline primary endpoint value and stratification factors are among the covariates fixed in advance. Description has its own conventions: n (%) for categorical variables, and mean ± SD, median, range/IQR, min and max for continuous ones.

Power is reserved for the primary efficacy endpoint. Section 9.2 says so and concedes that the study is not formally powered for multiple comparisons over all secondary endpoints. When power is limited, secondary analyses may be regarded as exploratory and hypothesis-generating.

Adverse events (AEs) sit on the descriptive side. After MedDRA coding by System Organ Class and Preferred Term, tables count participants with any AE, with AEs of Possible, Probable or Definite relationship to treatment, with CTCAE Grade 3-4 events, serious events, events causing dose reduction or discontinuation, and fatal Grade 5 events. Arms are compared without formal testing, though a clinically relevant risk difference may be computed.

Serious AEs and AEs leading to discontinuation are tabulated separately, and each death receives a narrative listing of cause, relationship to the intervention and timing after the last dose. Shift tables track hemoglobin, ANC, platelets, creatinine, ALT, AST and bilirubin from baseline to worst post-baseline CTCAE grade. Potentially Clinically Significant values are counted against defined thresholds such as ALT >3× ULN, ANC <1.0 × 10^9/L or hemoglobin <8 g/dL.